**Shouldn't cloudflared target the proxy by service name? `localhost` inside a container normally means the container itself.**

Here `localhost:8080` does reach the proxy, thanks to the `network_mode` line. The Docker Compose quickstart for MCP tunnels on Claude Platform (research preview) defines the service this way:

```yaml
cloudflared:
  image: cloudflare/cloudflared@sha256:0e56c13c7058fcef9c4f0e7d83372f82330548dbf8f8b366f3d8b506526d93b2
  command: tunnel --no-autoupdate run --url http://localhost:8080
  environment:
    - TUNNEL_TOKEN
  network_mode: "service:mcp-proxy"
  restart: unless-stopped
```

Setting `network_mode: "service:mcp-proxy"` ties `cloudflared` to the network of the `mcp-proxy` service, whose config has `listen_addr: ":8080"`. Keep the command as written. `TUNNEL_TOKEN` is listed without a value because it comes from your environment, so export the **Token** copied from the tunnel's **Connection** section in the Claude Console before you start the stack.